Back from a week off, Hana, who maintains a small online shop's backend, finds that her daily error summary stopped arriving. A colleague had archived the agent during a cleanup.

Her summary comes from the Sentry triage quickstart in `anthropics/claude-quickstarts`, a scheduled Claude Managed Agents deployment. Its `skill.md` explains that permanent failures pause the deployment automatically and set `paused_reason`. The errors `vault_not_found_error`, `agent_archived_error` and `environment_archived_error` all do this, so a misconfigured deployment doesn't keep failing on schedule indefinitely. Transient failures, such as rate limits and backend errors, don't pause it.

To see what happened, Hana lists the history:

```bash
uv run python runs.py
```

Every trigger writes a deployment run record, and the record carries `error.type` when no session was produced. The list therefore shows both permanent and transient failures.